To test a handler offline, a QA engineer at a pet care advice app needs a realistic fixture of the message that announces a limit on a user. His first draft invents a reason field and a copy of the user record.

User profile events, part of organization webhooks (beta on the Claude API), carry IDs only, not the action or the profile. Anthropic doesn't send them, since delivery isn't live, but the format is documented:

```json
{
  "type": "event",
  "id": "whe_4f2a9c1e7b3d5a8f0e6c2b9d1a7f3e5c",
  "created_at": "2026-10-15T17:02:41Z",
  "data": {
    "type": "user_profile.enforcement_action_opened",
    "id": "uprof_011CZkZCu8hGbp5mYRQgUmz9",
    "enforcement_action_id": "enac_011CZkZEq4TnWb7xLfRgPm2v",
    "organization_id": "org_011CZkZBj9RsYd3wNcHvKq6t"
  }
}
```

The top-level `id` identifies the event, while `data.id` is the profile's ID. The event type to branch on is `data.type`, because the outer `type` is `"event"`. `data.enforcement_action_id` starts with `enac_` and identifies the restriction or ban.